**Auth tab (MCP Inspector TUI)**

The **Auth** tab of the MCP Inspector TUI, its terminal interface, is reached with the `a` key. It displays the same OAuth fields as the Connection Info panel in the Inspector's web client: authorization status, client registration type, client ID, granted scopes, and the access token. Clearing OAuth state works the same way it does in the web client, including revoking the grant unless the server's **Revoke tokens on clear** setting is off.